**First day using command-line tools. The `ant` installer finished, but how can I tell that it worked? And when a newer release comes out, what do I run?**

Ask the tool for its version to check the installation of `ant`, Anthropic's CLI for the Claude API:

```bash
ant --version
```

Updating depends on how you installed it. For an installation made with the curl script, the update step is the same command you used the first time, run again:

```bash
curl -fsSL https://platform.claude.com/install/ant.sh | sh
```

That repeat-the-command method applies to curl installations of `ant`. After it finishes, `ant --version` serves as the check once more.